`Role` enum cases lose two uses in the Claude API PHP SDK for API version `2026-10-21`. Passing one to `withRole()` makes PHP throw a `TypeError`, because that method now takes only the string. To give a message another role, build the class for that role, such as `AssistantMessageParam`. A message array whose `'role'` holds a `Role` case still runs, but the PHPStan static analyzer now reports it, so write the string:

```php
['role' => 'user', 'content' => 'Hello, Claude']
```